Darnell manages social posts for a gym. A design is finished, and he needs an image link to preview it and attach it to a HubSpot post. The Canva API reference in the canva-creator skill, from Anthropic's small-business plugin, gives the export call, which takes the `design_id` and a `format` object:

```
POST /exports
{
  "design_id": "<design_id>",
  "format": {
    "type": "png",
    "export_quality": "regular",
    "pages": [1]
  }
}
```

Export runs as a job, so `GET /exports/{job_id}` is polled until `status == "success"`. The response then includes a list, `urls[]`, and its first entry, `urls[0]`, serves as both the preview link and the HubSpot attachment URL. The reference describes this export URL as permanent, unlike the autofill thumbnail, which expires within minutes.